Someone working in Slack on a group direct message can still edit Claude's `instructions` or `model`, while the same manual edit anywhere else is refused. Likewise, a person can begin or stop using a self-hosted runner pool, but any other manual change to the environment (`environment_id`) is turned down. Both exceptions belong to the setting rules that apply while Claude Tag read-only mode is on. That mode accompanies the beta Claude Tag API, which only Claude Enterprise organizations can use.